# Vendor Questionnaire Response: Language Coverage for a Claude-Based Product

A software vendor whose product runs on Claude received three questions from a prospective buyer that operates in Arabic, French and English. Its answers follow.

**1. Does non-English use restrict which Claude model can be deployed?**

It does not. Multilingual support, meaning Claude's handling of input and output in most world languages that use standard Unicode characters, is available on every model. Claude Opus 5.6, Claude Sonnet 5.6 and Claude Haiku 5.5 are all eligible, as is any other Claude model. Performance does vary by language, so we test Arabic and French directly.

**2. Our infrastructure is on AWS. Which options carry multilingual support, and through which APIs?**

Three platforms are relevant. Claude Platform on AWS provides multilingual support for all models through two APIs, the Messages API and Managed Agents. Amazon Bedrock provides it for all models through the Messages API, and Amazon Bedrock (bedrock-runtime) does the same. Neither Bedrock option lists Managed Agents for multilingual support, so a design built on Managed Agents points to Claude Platform on AWS among these three.

**3. One subsidiary uses Microsoft Foundry and another uses Google-managed Claude models. What applies to them?**

Both belong to the group of four platforms where the Messages API is the sole API listed for multilingual support. The full group is Microsoft Foundry, Claude Models on Google Cloud (Google managed), Amazon Bedrock, and Amazon Bedrock (bedrock-runtime). All models are covered through the Messages API on each of the four, so a Messages API integration suits both subsidiaries.